**A default to review after installation**

Do you want scripts from your agents running inside the server itself? Anyone who installs self-hosted Claude Managed Agents should answer that question, because the behavior is already active by default. Keeping it or switching it off is your decision as the operator. The feature responsible is dynamic workflows, which is in beta.